Lucía designs training decks at a retailer whose AI models run on Google Cloud. She is working in PowerPoint, a Microsoft app, so she is surprised when the Claude add-in asks for a Google sign-in, and she wonders whether her personal Google account will do.

The prompt is expected with Vertex AI direct, the connection path on which Claude for Microsoft 365 talks straight to Google Cloud Vertex AI. This path authenticates through Google OAuth. During setup her admin created a Google OAuth client, and Lucía has to sign in with the Google account that the admin authorized through it, not just any account she owns. Once she is authenticated, the add-in reads the configuration her admin provisioned and calls Vertex AI directly, without an intermediary gateway.